**What URL do I hit to see the version history of a memory store on Bedrock?**

Send a GET request to the List Memory Versions endpoint of the Claude API, which is in beta on Amazon Bedrock:

```
https://bedrock.$AWS_REGION.amazonaws.com/anthropic/v1/memory_stores/$MEMORY_STORE_ID/memory_versions
```

You fill in two values. The AWS region goes into the host name, between `bedrock.` and `.amazonaws.com`. The memory store ID, a `memstore_...` value that names the store whose history you want, goes into the path after `/memory_stores/`. The path starts with `/anthropic/v1/`, so keep the `anthropic` segment. The response lists the store's memory versions newest first, and each version records one change to a memory: `created`, `modified` or `deleted`.